An interactive-fiction engine runs on Claude Fable 5.1 and is licensed to publishers who each use a different platform. The engine's author wants one option for choosing where the model runs, and wonders whether it has to be disabled for some publishers.

It can stay enabled on all three platforms that list data residency: the Claude API, Claude Platform on AWS and Claude Models on Google Cloud (Anthropic managed). Claude Fable 5.2, Fable 5.1 and Fable 5 are supported on each of them.

The option maps to `inference_geo` on a Messages API call to `POST /v1/messages`:

```json
"inference_geo": "global"
```

The value `"global"` is the default and allows any available geography, while `"us"` restricts inference to US-based infrastructure. If the engine later adopts Managed Agents, data residency for these Fable models is listed there on the Claude API and Claude Platform on AWS only.